The use-case-triage skill of the ai-governance-legal plugin (anthropics/claude-for-legal) includes a template table of conditions for a CONDITIONAL AI use case, filled with six example requirements and owners. An AI impact assessment goes to AI governance counsel, and a privacy review or PIA to privacy counsel. Product owns a human-in-the-loop requirement with no automated decisions, while Product / Legal owns disclosure to affected parties. Procurement holds the restriction to a specific approved vendor only, and the GC holds legal sign-off.